**Claude Data: data stories, narrated videos, and design systems**

Claude Data, the generally available successor name for Claude Dashboards, lets users work with Claude to craft stories from data. Claude can help draft data stories or narrated videos from a user's metrics, and the user reviews them before sharing. Design systems are also supported in Claude Data, so that what a team produces there matches its look and feel.